`git.allowed_hostnames` is the list of Git hosts that sessions in self-hosted Claude Managed Agents can use. A host that isn't listed can't be cloned from or pushed to. The list lives in the server's settings file:

```yaml
git:
  allowed_hostnames:
    - github.com
```

After editing the file, apply the change. Listing a host without `allowed_push_refs`, as here, gives agents read-only access to it.